**QA found that one tester has a different user ID in our staging app than in production. Both use signing in with Claude. Bug?**

No, that is the expected result when staging and production are separate OAuth apps. In signing in with Claude, a Beta Service whose behavior can change during the beta, the `sub` claim of the ID token is pairwise. Inside one OAuth app, a person's Claude account keeps the same stable `sub`. Any other app receives a different value for that account, and owning both apps yourself doesn't change this. Your tester therefore has one `sub` in staging and another in production, and a user row keyed on the staging value won't match after a production sign-in.